A developer at a furniture retailer has just moved her returns helper's instructions and API calls into the main support agent, and she wants to know whether anything improved. Anthropic's single-agent-loop-kit (GitHub repository anthropics/single-agent-loop-kit) calls this change a fold: a subagent's knowledge becomes a skill and its API calls become tools of the main agent. Step 3 of the kit, "Fold a subagent into the main agent", begins measuring by running the eval as the next variant, meaning the next scored version of the system. She writes `change.md` in the variant directory, and its first line says what changed. Then she compares the result with the last variant that was kept:

```bash
python3 <skill folder>/scripts/compare.py .claude/hillclimb/<flow> <last kept variant> <this variant>
```

The kit scores every change on the same eval before and after, and a subagent goes away only when the numbers say its replacement holds.